**Administrator briefing: deploying Claude Code 2.1.71 through 2.1.75**

Four changes in this range of Claude Code releases affect people who manage the tool for a team.

*Windows managed settings (breaking change, 2.1.75).* Claude Code removed its deprecated fallback location for the managed settings file on Windows. Use the second path below.

```
Removed fallback:  C:\ProgramData\ClaudeCode\managed-settings.json
Use instead:       C:\Program Files\ClaudeCode\managed-settings.json
```

*Plugin precedence (2.1.74).* When a developer loads a local dev copy of a plugin with `--plugin-dir`, that copy takes priority over an installed marketplace plugin of the same name. There is one exception: a plugin that managed settings force-enable is not overridden.

*Provider models (2.1.73).* Organizations on Bedrock, Vertex or Microsoft Foundry saw the default Opus model change to Opus 4.6, replacing Opus 4.1. The release also introduced `modelOverrides`, a setting that ties model picker entries to custom provider model IDs. Bedrock inference profile ARNs are an example of such IDs.

*Project plugins and MCP servers (2.1.71).* Running `/plugin uninstall` on a project-scoped plugin stopped editing `.claude/settings.json`. It disables the plugin in `.claude/settings.local.json`, so teammates are unaffected. In the same release, an MCP server supplied by a plugin started being skipped if it has the same command or URL as a manually configured server, which prevents duplicate connections and tool sets. The `/plugin` menu lists these suppressions.